# Worked example: an addition tool with the PHP SDK tool runner

The tool runner is a beta feature of the Anthropic PHP SDK that runs tools on Claude's request and returns their results automatically. A PHP tool is an `Anthropic\Lib\Tools\BetaRunnableTool`, built from two named arguments. `definition` holds the name, description and JSON schema, and `run` holds the closure that executes the tool.

```php
<?php

use Anthropic\Client;
use Anthropic\Beta\Messages\BetaTextBlock;
use Anthropic\Beta\Messages\BetaToolUseBlock;
use Anthropic\Lib\Tools\BetaRunnableTool;
use Anthropic\Messages\Model;

$client = new Client();

$calculateSum = new BetaRunnableTool(
    definition: [
        'name' => 'calculate_sum',
        'description' => 'Add two numbers together.',
        'input_schema' => [
            'type' => 'object',
            'properties' => [
                'a' => ['type' => 'number', 'description' => 'First number'],
                'b' => ['type' => 'number', 'description' => 'Second number'],
            ],
            'required' => ['a', 'b'],
        ],
    ],
    run: fn (array $input): string => (string) ($input['a'] + $input['b']),
);

$runner = $client->beta->messages->toolRunner(
    maxTokens: 1024,
    messages: [['role' => 'user', 'content' => "What's 15 + 27?"]],
    model: Model::CLAUDE_OPUS_5_6,
    tools: [$calculateSum],
);

foreach ($runner as $message) {
    foreach ($message->content as $block) {
        switch (true) {
            case $block instanceof BetaTextBlock:
                echo $block->text, "\n";
                break;
            case $block instanceof BetaToolUseBlock:
                echo "[Tool call: {$block->name}]\n";
                break;
        }
    }
}
```

The closure here takes its input as an array and gives back a string, which explains the `(string)` cast around the sum. A tool with structured output, such as a temperature and a condition, would encode its array with `json_encode([...])`.

The runner targets Claude Opus 5.6, and the outer `foreach` walks through the messages it yields. Inside each message, `instanceof` separates the content blocks. A `BetaTextBlock` exposes its text as `$block->text`, while a `BetaToolUseBlock` reveals which tool was requested through `$block->name`.